On busy days, Keiko's quality assurance team has several investigations going in Slack at once. Follow-up notes get posted in different places, and she worries about two people unknowingly working on one defect.

Claude Tag, Anthropic's product for adding Claude to a Slack channel, speaks to that worry. According to Anthropic's announcement of August 13, 2026, the conversations aren't walled off from each other. Two things follow. When someone posts an update, it lands in the right workstream, meaning the piece of work that Claude already has open on that subject. And when two investigations turn out to be the same bug, that connection gets made.

This depends on Claude using context from across the channel. One of its four possible moves is to route a message to work it has in flight when the message adds to an open workstream.